**Does an unreadable message extend the deadline?**

No. A team that spends days chasing errors on a flagged message read in the Safety Cases API gains no additional time by doing so. The practical course is to switch to other evidence, either a Transcript from the Case bucket (if the workspace has one) or the team's own logs, and answer on that basis. The limit that applies in both situations is the Safety Case's response period of 7 days.